**`claude --plugin-dir`**

`claude --plugin-dir` starts Claude Code, Anthropic's command-line coding tool, with a Claude plugin loaded from a local folder. With the plugin loaded this way, the developer can try its skills and commands. The plugin does not have to be in a repository yet. The command and flag are written as follows:

```
claude --plugin-dir
```